**Finding the gaps that make Claude guess**

"Who booked the boardroom at 2 p.m.?" might lead Claude to call `find_available_rooms`, which shows only rooms nobody has booked. "Find me a room with a projector" might lead Claude to assume the returned rooms have projectors. Each request exposes a missing sentence: one saying not to use the tool to see who booked a room, another saying it returns no equipment details. Running realistic requests like these past the text, and writing one sentence per gap, is how a developer finds what an MCP tool description lacks.